**Q: New admin here! We'd love to know whether people use Claude more in spreadsheets or in slide decks. Is Office usage lumped into one number?**

It is split by product. Each row from List User Activity (`GET /v1/organizations/analytics/users`), a beta Claude API endpoint, includes `office_metrics`, which reports Office Agent activity in four fields: `excel`, `outlook`, `powerpoint` and `word`. Each holds the user's Office Agent metrics within that one Office product, so you can compare `office_metrics.excel` with `office_metrics.powerpoint`.

You can also sort on these metrics. For example, `order_by=office_metrics.excel.message_count` ranks users by Excel messages, highest first by default. To call the endpoint, your organization must be on a Claude Enterprise plan and use an API key with the `read:analytics` scope.